**`new ActivitySource("MyService")` with the Anthropic C# SDK**

`new ActivitySource("MyService")` creates the object that starts your own OpenTelemetry spans in C#. Its `StartActivity("summarize_issues")` call opens a span, and an Anthropic C# SDK call placed in the `using` block runs inside it. Below, `parameters` holds a `user.message` event for the beta sessions method. The name `"MyService"` also has to be added to the tracer provider (the span collector) with `AddSource`, beside `com.anthropic.sdk.csharp*`.

```csharp
var source = new ActivitySource("MyService");

using (source.StartActivity("summarize_issues"))
{
    await client.Beta.Sessions.Events.Send(session.ID, parameters);
}
```